The Ampolletta plugin, which GLP Labs makes for the Claude marketplace, has a single item under "What's included" on its listing. That item is `register.tsx`, and its component type is given as Hook. No other components are shown for Ampolletta, whose tagline describes it as keeping Claude's usage limits always in view, in plain words.